**Our router picks a Claude model per request. Any restriction once Agent Skills are involved?** *Until now it has chosen freely from every model we have access to.*

Yes, narrow the pool for those requests. Agent Skills (folders of instructions, scripts, and resources named in the Messages API `container` parameter) depend on the code execution tool, which has to be in the request's `tools` array. The model therefore needs to be one that the tool supports. Check the API support section of the code execution tool's documentation, and let the router select only from models listed there whenever a request includes Skills. The dependency exists for Anthropic's pre-built Skills and for custom Skills alike, so one rule in the router handles both.